A farmers'-market vendor directory is adding its own S3 bucket, and the deploy fails because the name is already in use. During setup of customer-owned storage for Enterprise Frontier Safeguards (EFS, in beta), the remedy depends on the tool and on who holds the name.

With CloudFormation, delete the failed stack and the storage destination (the bucket's entry under **Storage destinations** in the Claude Console), then connect a new destination with another bucket name.

With Terraform, when another AWS account has the name, delete the storage destination, connect a new one under another name, and apply with the commands that the **Connect storage** dialog gives for the new destination.

When the bucket sits in your own AWS account from an earlier Terraform apply, keep the name. Either restore the folder's state or run `terraform import`.